A news-digest app shows a short teaser of each summary, so its developer stops reading Claude's stream after the first few fragments. The next line asks for the assembled reply, and the Java program throws an exception there.

This is the expected behavior in the Claude Java SDK. `MessageAccumulator`, the helper that builds the final message from streaming events, has a `message()` method that throws unless the stream was read to its end. Quitting early leaves it with an unfinished stream.

The fix is to consume all events and limit the teaser in the display code:

```java
MessageAccumulator accumulator = MessageAccumulator.create();
try (StreamResponse<RawMessageStreamEvent> streamResponse = client.messages().createStreaming(params)) {
    streamResponse.stream()
        .peek(accumulator::accumulate)
        .forEach(event -> { /* update the teaser, ignore the rest */ });
}
Message message = accumulator.message(); // the stream has been fully read
```

If the app really does abandon the stream partway, it should skip the `message()` call.